**Published (plugin bundle status)**

**Published** means that a version of a plugin bundle is live in the Claude directory. The status card in the developer portal also reports on any newer version, for example that it is being scanned, is waiting with a reviewer, or didn't pass. A newer version that doesn't pass leaves the published one unaffected. Nobody needs to act unless the card names a newer version that needs changes.